**Why does my Managed Agents loop quit before the agent finishes?**

*My TypeScript client for Claude Managed Agents treats `session.status_idle` as "done" and exits. Runs that use tools end too early. Doesn't idle mean finished?*

Not always. Check `event.stop_reason.type` on the idle event. The value `requires_action` means the session is waiting on your client, so the loop has to keep streaming. Exit only for other stop reasons. Because a bare `break` inside a `switch` leaves just the `switch`, label the loop and break to the label:

```typescript
const stream = await client.beta.sessions.events.stream(session.id);

loop: for await (const event of stream) {
  switch (event.type) {
    case "session.status_idle":
      if (event.stop_reason.type !== "requires_action") break loop;
      break;
  }
}
```